`BetaServiceAccountWorkspaceMember` is the object that the beta Claude API endpoint Update Service Account Workspace Member returns with HTTP 200 after changing a service account's role in a workspace. An example response shows six fields, including the boolean `implicit` and a `type` of `"service_account_workspace_member"`:

```json
{
  "created_by_actor_id": "created_by_actor_id",
  "implicit": true,
  "service_account_id": "service_account_id",
  "type": "service_account_workspace_member",
  "workspace_id": "workspace_id",
  "workspace_role": "workspace_admin"
}
```